**Flashcards: limits and guarantees of Access Transparency**

These cards review Access Transparency, which writes an `anthropic_access` activity to an organization's Compliance API Activity Feed when an Anthropic employee views its covered content.

**Card 1**
*Front:* Where is the control that disables Access Transparency?
*Back:* A customer has none. It can't be turned off in the Claude Console, and it can't be turned off through the API.

**Card 2**
*Front:* An administrator reads the Activity Feed. How is that read categorized?
*Back:* As the organization's own activity. Compliance API reads, admin actions and API calls are covered by standard Activity Feed event types, outside Access Transparency.

**Card 3**
*Front:* Name the Claude for Enterprise and Claude Apps products that the feature leaves out.
*Back:* claude.ai Enterprise seats, Claude for Work, Cowork and Claude in Chrome.

**Card 4**
*Front:* Does any consumer plan qualify?
*Back:* No. Claude Free, Pro, Max and Ultra are all excluded.

**Card 5**
*Front:* What makes the events tamper-evident?
*Back:* The transparency log, currently in beta. It is signed and append-only, and the organization can verify it independently of Anthropic's serving systems.

**Card 6**
*Front:* One event was recorded before the organization's transparency log was created and another was recorded afterward. Which one is committed to the log?
*Back:* The later one. Commitment applies to events recorded after the log is created.